**I denied a spend limit increase request with the Claude API and looked at `actor` in the response. That's supposed to be me, since I took the action, right?**

No, `actor` is the requester. In the Claude API's `SpendLimitIncreaseRequest` object, `actor` says who submitted the increase request. The field you want is `resolved_by`, which says who approved or denied it.

Suppose a teammate asks for a higher daily limit and an administrator turns it down. The teammate appears in `actor`, and the administrator appears in `resolved_by`. The two fields have separate types, `SpendLimitIncreaseRequestActor` and `SpendLimitIncreaseRequestResolvedBy`. Note that `resolved_by` is nullable, so check for `null` before reading anything inside it.